A team that skips setup can still ask @Claude in Slack to run a rotation handoff, post an incident status update or investigate an alert. Those skills function without the team's part of the shared oncall memory having been written. When setup is missing, they offer it a single time. The setup in question is `oncall-init`, which the README of the claude-tag-oncall plugin lists first in its rollout while noting that everything after it also works without it.